A developer is adding recall of past trips to a travel-planning assistant, so that returning users need not repeat their seat and hotel preferences. While writing the design notes, she compares Claude Platform features by their data handling status and reaches the one that would keep these notes between chats.

That feature is the memory tool, used on `/v1/messages` in the Messages API, which lets Claude save and read files under `/memories` across conversations. Its status for zero data retention (ZDR) is Eligible, with one condition: restrictions apply to Covered Models. Her notes should carry both parts, since the eligibility is qualified. The tool is available on all models, but that availability does not remove the ZDR restrictions for Covered Models. Memory storage itself is client-side, so she controls how long the preference files are retained.